**Exercise: put the steps in order for a new staff organization**

Your company offers Enterprise Frontier Safeguards (EFS, in beta on Claude Platform) to its customers. The organization carrying customer traffic has Legacy zero data retention (Legacy ZDR) organization-wide. You want a new internal organization, the separate one for staff use of Claude, to receive that setting. Arrange these steps:

- A. Set up EFS in a new workspace of the internal organization.
- B. Create the internal organization in the Verification Portal.
- C. Accept the EFS terms.
- D. Confirm that Legacy ZDR is on in the internal organization.

**Answer: C, B, D, A.**

*C precedes B.* Legacy ZDR carries over only when the terms are accepted before the new organization is created. Reverse the two and no copy is made.

*What B involves.* In the portal, select the customer-traffic organization, open **Programs**, and follow the steps on the **Enterprise Frontier Safeguards** card. You could link an existing organization instead of creating one. In both cases the link can't be undone, and later portal changes need someone who is an admin of all the linked organizations.

*D precedes A.* Setting up EFS too early stops the copy. So does setting up a customer-managed key there or turning off Anthropic Human Review. To perform D, switch to the internal organization in the Claude Console and reload https://platform.claude.com/data-controls/retention. Under **Policy for new workspaces**, **Anthropic managed** gives way to **Legacy ZDR**. If it never turns on, ask your Anthropic account team.

**Extension.** What else does an organization created in the portal need before it can send requests? It needs its own credits or a contract. If you use US-only inference, also check that each of its workspaces has that setting.